`unrestricted` is the networking mode to avoid when fixing Claude API sandbox-restriction errors in Claude Managed Agents (beta, header `managed-agents-2026-04-01`). With it enabled, anything in the cloud sandbox can leave. The warning holds even when a 400 or 403 message received in a `limited` sandbox ends by suggesting a sandbox with full or unrestricted network access. Leave that suggestion aside and move the failing calls out of the sandbox.